# Bundle credentials and Bundle Domains compared

The beta Claude Tag API has two ways to shape the requests made from sessions tied to a Bundle, the object that is attached to Slack channels or workspaces. A credential is a stored secret for certain hosts and paths. A Bundle Domain is a rule that allows or blocks requests.

| | Credential | Bundle Domain |
|---|---|---|
| Created with | `POST /v1/organizations/claude_tag/bundles/{bundle_id}/credentials` | `POST /v1/organizations/claude_tag/bundles/{bundle_id}/domains` |
| Effect | Sessions using the Bundle reach its hosts and paths, and Claude Tag adds it to those requests | Requests are allowed or blocked in sessions that can use the Bundle |
| HTTP methods | Any | `GET`, `HEAD` and `OPTIONS` by default when a named host is allowed |
| Repeat after a timeout or 5xx | Returns 409 if it was stored | Returns 409 if it was stored |

They share one exclusion. In an Anthropic-hosted environment, neither affects Claude's fetch tool, and neither affects API requests or Git operations on GitHub.

Retry behavior also matches. Either creation request can be sent a second time after a timeout or a 5xx error, and a 409 then shows that the earlier attempt was stored.

Domains carry two further rules. Allowing a named host stops other methods that only the environment had allowed. A block is also not final, since a Bundle attached closer to the channel can override it. To review the hosts that a Bundle allows or blocks, send `GET` to the domains path, which is List Bundle Domains and sorts newest first by `created_at`.